Halfway through a long debugging session, Kenji turns a safety warning back on. He is reluctant to restart, because he would lose his momentum, and he wonders whether the warning is active yet.

For rules made with the hookify plugin, no restart is needed. Enabling or disabling a hookify rule takes effect immediately, on the next tool use. The plugin's configure command, which toggles rules by editing the `enabled` field in files matching `.claude/hookify.*.local.md`, says so in its confirmation: "Changes apply immediately - no restart needed". Kenji can check by asking Claude to run something the rule watches for. With a rule about `rm -rf` enabled, a request like this should show the warning message:

```
Run rm -rf /tmp/test
```